**Q: So even in auto mode, Claude stops to show me the edited image before turning it into a QuickDesign video? I figured that's about money.**

That's right on both counts. Under the `quickdesign` skill, Claude shows a Nano Banana (`nano-banana-2`) image edit and waits for the user's visual approval before feeding it into Seedance 2.0 R2V, the reference-to-video model. This gate does not compress in auto mode, unlike the plan summary before video generation, which auto mode displays without waiting for a "go". The skill's reason is the price gap: a Banana edit costs about 12 credits and a Seedance video about 250-500 credits. In the skill's words, "a wrong reference auto-chained burns 50× the cost."